**Q: Uploading a custom skill directory to the Claude API. Python SDK. What's the call, and where does the folder helper come from?**

Call `client.skills.create` with two arguments. `display_name` is the human-readable name of the skill, and `files` takes the result of `files_from_dir`, a helper imported from `anthropic.lib` that you point at the local skill directory. This is the form used in the Claude Cookbook custom Skills tutorial of October 15, 2025:

```python
from anthropic import Anthropic
from anthropic.lib import files_from_dir

client = Anthropic(api_key=API_KEY)

skill = client.skills.create(
    display_name="My Skill",
    files=files_from_dir("path/to/skill")
)
```

The directory must contain a `SKILL.md` file, which holds the instructions and YAML frontmatter; everything else in it is optional. Choose a `display_name` that no existing skill uses, because skills cannot have duplicate display titles.